# Which Claude admin page answers which question

This guide is for Owners and Primary Owners on Claude Team and Enterprise plans. To open Analytics, click your initials in the lower left corner and select Analytics. From there you reach the Overview, the product-specific options for Chat, Claude Code, Claude Design and Cowork, and Surveys. Two useful views sit in Organization settings instead.

**Are developers accepting Claude Code's suggestions?** Go to Analytics > Claude Code and open Productivity, the first of three tabs (Productivity, Usage, Value). It shows suggestion accept rate, lines of code accepted, pull requests and lines of code with Claude Code, adoption, total PRs per user, and a leaderboard from which you can export users.

**Which skills and MCP servers do Claude Code users rely on?** The Usage tab, refreshed daily, lists users with skills, top skills, known and top MCP (Model Context Protocol) servers, tool usage, feature adoption and sessions by agent type.

**How many people use Claude Cowork?** Analytics > Cowork gives sessions per day, the percentage of users with one or more sessions, and daily, weekly and monthly active users.

**Is a spend limit stopping anyone?** Check "Blocked by a spend limit" at the top of Organization settings > Usage. It is built for usage-based Enterprise plans. An organization with no usage-based seats sees only how many members are blocked or near their limit right now.

**Are artifacts on Explore being viewed and reused?** Owners find this as Explore usage in Organization settings > Artifacts.

**What do users think?** Ask them directly through Surveys.